**I figured a Managed Agents agent on Bedrock only needs a model. Do I really have to give it an IAM role at creation too?**

You do. When you create a Claude Managed Agents agent on Amazon Bedrock (beta), the `execution_identity` field is required alongside `model`. Java and PHP spell it `executionIdentity`, and C# and Go spell it `ExecutionIdentity`.

The field names the IAM role that the agent's sessions run as. That role works as the default: a session may name another role, and it then runs as that one. AWS's page "Run your first agent on Amazon Bedrock AgentCore Runtime" gives the field's format along with sample requests.